**Making an agent read-only from Python**

A cleanup script that retires an unused agent in the Claude Managed Agents beta passes the agent's ID to one method and can log the timestamp that comes back. The action is permanent: new sessions can no longer reference the agent, though existing ones keep running. The response holds the archive time in `archived_at` (`ArchivedAt` in C# and Go, `archivedAt` in Java and PHP). With `agent` as the agent to retire, the Python SDK method is `client.beta.agents.archive`:

```python
archived = client.beta.agents.archive(agent.id)
print(archived.archived_at.isoformat())
```